Passwords and credit card information are examples of the sensitive input that Claude's two browsers are designed to hide, although detection can miss some of it. Separately, the most recent screenshot can be seen during a check, and a copy of it can be kept by Anthropic in the record of that check. The checks in question are the automated safety checks that the desktop app's built-in browser and the Claude in Chrome extension run before most actions in Auto.